A trial without formal efficacy or futility looks runs to full enrollment unless safety concerns come up, and it still needs safety oversight. That oversight comes from continuous monitoring by investigators and from periodic review of aggregate data, at a stated frequency, by a chartered Data and Safety Monitoring Board (DSMB) or Safety Monitoring Committee (SMC), with the DSMB able to recommend ending the study. Anthropic's clinical-trial-protocol skill, in the anthropics/healthcare repository, writes this arrangement into Section 9.4.6 for protocols that plan no interim analyses.